Listing archived files in Zoom Meeting has no base scope in the Zoom plugin's granular scopes reference (Anthropic's knowledge-work-plugins repository); the two options given are `archiving:read:list_archived_files:admin` and `archiving:read:list_archived_files:master`. Two other archiving operations do have a base granular OAuth scope alongside an `:admin` form. Changing an archived file's auto-delete status uses `archiving:update:archived_file_auto_delete_status` or that name with `:admin` appended, and fetching one meeting's archived files uses `archiving:read:archived_files` or `archiving:read:archived_files:admin`.